**Q: `hover` input fields, Claude API beta browser toolset?**

There are two. The first is `target`, of type `BetaBrowserClickTarget`, which says where to act: either a viewport coordinate or an element reference. The second is `tab_id`, an optional string or null that picks the tab. When `tab_id` is omitted, the action uses the active tab.

A coordinate target is measured in viewport pixels:

```json
{ "target": { "type": "coordinate", "x": 120, "y": 340 } }
```

An element target uses a reference returned by an earlier `read_page` or `find` result:

```json
{ "target": { "type": "ref", "ref": "ref_7" } }
```

References are scoped to the tab that produced them and go stale after navigation or a major re-render.